**Q: To be thorough, I'm marking a cache breakpoint on my `tool_addition` block and again inside the tool definition it carries. Any problem with that?**

Yes, pick one location. With the Claude Messages API's `inline-tools-2026-09-15` beta header, a `tool_addition` block in a `role: "system"` message can define a tool by value through a `tool_definition` object. The `cache_control` field, which marks a prompt cache breakpoint, goes either on the block or in the `definition`, not both.

Two further rules apply. The marker counts toward the request's breakpoint limit wherever you put it, so include it in your total. A deferred definition, meaning one with `defer_loading: true`, can't carry `cache_control`.